**One message format for Claude, OpenAI and Gemini**

Working across multiple LLM provider APIs, including Claude, OpenAI and Gemini, is a design goal of Model Context Protocol (MCP) sampling, the feature by which servers obtain model generations via clients. The format has only two roles. A model's request to call a tool arrives in the `CreateMessageResult` under "assistant", and the tool's output returns under "user" in a message holding nothing but tool results. Protocol version 2026-07-28 deprecated the feature, which means it SHOULD NOT be picked for new implementations, while existing ones SHOULD move to using provider APIs directly.